**Q: Saw `claude_artifact_listing_lock_updated` in our Claude activity feed. Did an admin just cut off access to that artifact?**

No. A listing lock leaves unchanged who can open the artifact. In the Claude Compliance API (`GET /v1/compliance/activities`), `claude_artifact_listing_lock_updated` means an organization admin did one of two things: locked the artifact as unlisted, which stops its owner from listing it again, or removed such a lock. Because the same activity type covers both locking and unlocking, its presence alone doesn't tell you the direction. If you want to know whether access to the artifact changed, check `claude_artifact_sharing_updated`, which records updates to an artifact's sharing settings.